# Decision guide: single agent, subagents, or dynamic workflow?

The Claude Agent SDK gives you three options for a multi-step task, and they differ in who holds the plan. With a single agent or with subagents (workers spawned by a lead agent), Claude holds it. With a dynamic workflow, a script executed by the Claude Code runtime holds it. Workflows need Claude Code v2.1.154 or later. The questions below narrow the choice.

**How much work is there?**
- A single agent reaches as far as one context window.
- Subagents handle a few delegated tasks per turn.
- A dynamic workflow coordinates dozens to hundreds of agents per run.

A task that is bigger than one context window is the first reason to pick a workflow.

**Must verification happen?** If you want checking enforced by the structure of the run, choose a workflow. A verification pass in a workflow executes because the script contains it.

**Is the orchestration worth keeping?** A workflow's script is an artifact: you can read it, save it, edit it, and run it again. When that has value to you, it is the third reason to choose a workflow.

**What if the run is interrupted?** Interrupting a single agent or a subagent run restarts the turn. A dynamic workflow is resumable, with the condition that the resume happens within the same session.

**What does it cost?** A workflow is paid for in tokens, because it spawns many subagents and they use substantially more tokens than a single-agent session. If the task fits in one context window, needs no structurally enforced verification, and has no orchestration you would reuse, none of the three reasons to pay that price applies.